While waiting at a dentist's office, a mobile game developer thinks of a bug fix she wants underway before she gets home. Her phone is the only device she has with her, and she wonders whether she can begin the work from there.

She can, using Claude Code cloud sessions, which run on Anthropic-managed cloud infrastructure. On the phone, she opens the Claude mobile app and starts a session from the Code tab.

That is one of four entry points. In a browser, a session starts at claude.ai/code. The desktop app can start one too. In a terminal, the command is:

```
claude --cloud
```

On days when she is at her desk, any of those three routes is open to her as well.